**With an `org:admin` OAuth token, can I enable any federation rule for a workspace over the API, regardless of the rule's scope?**

Not necessarily. Each workload identity federation rule has an `oauth_scope`, and that value affects what you can do through the Claude API's Add Federation Rule Workspace endpoint (`POST /v1/organizations/federation_rules/{federation_rule_id}/workspaces`). Using an OAuth token, you can manage rules whose `oauth_scope` is `workspace:developer` or `workspace:inference`. For a rule with any other scope, you may need a Console session instead. Don't confuse the two scopes involved: `org:admin` is what your own access token must carry to call the endpoint, while `oauth_scope` is a property of the rule you are enabling.